# Worked example: one pull request through scan-plugins

Suppose a pull request changes three external entries in a plugin marketplace, here called `alpha`, `beta` and `gamma`. The repository runs `scan-plugins`, the Claude-based review action from `anthropics/claude-plugins-community`, with `model` and `scan-timeout-secs` left alone. Each plugin is therefore reviewed by `claude-opus-4-8`, and every request may take up to `300` seconds.

- `alpha` is small and passes.
- `beta` is large, so it takes several requests, each under its own 300-second timeout. Its verdict is `passes:false`.
- `gamma` hits a clone failure, so it cannot be reviewed and is listed as "not assessed".

**What the outputs hold.** The `scanned` output is a JSON array of full verdicts, each with these fields:

```
{name, passes, summary, violations, may_make_external_network_calls, may_download_additional_software}
```

The `failed` output is a JSON array naming the plugins with `passes:false`, which in this run means `beta`. The third output, `result`, takes one of three values: `pass`, `fail` or `skipped`.

**Whether the job fails.** That depends on `fail-on-findings`. At its default of `false`, the action is non-blocking, and findings surface as `::warning` annotations and a step-summary table. The maintainers can switch to a hard block:

```yaml
      - uses: anthropics/claude-plugins-community/.github/actions/scan-plugins@<PINNED-SHA>
        with:
          anthropic-api-key: ${{ secrets.ANTHROPIC_API_KEY }}
          fail-on-findings: "true"
```

With that setting, either problem is enough to fail the job. `beta` fails it through its `passes:false` verdict, and `gamma` fails it because an entry that was not assessed may not pass unreviewed.